**The immediate resend after a `5xx` or dropped connection**

The immediate resend applies to two failures of a Linked billing token refresh (Claude Platform OAuth, beta): a `5xx` that isn't a `503` refusal, and a network drop after the request went out. (A `503` refusal has a `retry-after` header and top-level `"type": "error"`.) The refresh might have worked, so send the refresh token exactly once more, right away. `auth.claude.com` has to receive it within 30 seconds of replacing the token. Since that moment is hidden from you, count from your first send and allow time for the second request to arrive.